Costs rose at a parking garage help kiosk after its developer turned on reuse of repeated prompt text. Each Claude Messages API request has a static system context in blocks 1 through 5, then block 6 with a timestamp and the driver's message, and `cache_control` sits on block 6.

This is a common prompt caching mistake. The cache entry is a hash of everything up to and including the marked block, so a new timestamp yields a new hash every time. The backward search checks blocks 5, 4, 3, 2 and 1, but no entry was ever written there, because writes occur only at breakpoints. Every request pays for a fresh cache write and never gets a read. The fix is to move `cache_control` to block 5, the last block that stays the same across requests. Each subsequent request then reads the cached prefix.